On Claude in Microsoft Foundry, deployments hosted on Anthropic can run Claude Fable 5.2 in fast mode, which has a dedicated model ID there. Messages API requests can also use fast mode with Claude Fable 5.2 on the Claude API and on both variants of Claude Models on Google Cloud, Anthropic managed and Google managed. The feature extends to Messages API requests for Claude Mythos 5.2. The Foundry model ID for Claude Fable 5.2 fast mode is `claude-fable-5-2-fast`.